**Custom content: the citation document type without automatic chunking**

Among the three document types for Claude API citations, custom content is the one that the API does not chunk further. Chunking means dividing a document into the pieces that Claude can cite. Plain text and PDF documents are divided into sentences automatically, whereas custom content stays in the blocks that the developer sends. That makes it the best fit for lists, transcripts, text with special formatting, and cases that call for more granular citations than sentences give.